A file can vanish from Anthropic's Compliance API without a deletion record of its own. When a chat is deleted and takes its attachments with it, the Activity Feed logs no `claude_file_deleted` entry for them. Explaining a 404 on a `claude_file_...` ID therefore takes two searches: one through recent `claude_file_uploaded` or `claude_file_deleted` activities, and another for the event on the chat that held the file, `claude_chat_deleted`.